Tier 1, Local Docker, is the local hosting setup for the Claude Agent SDK research agent in Anthropic's claude-cookbooks repository. It has two paths. The ephemeral path starts no server: the container handles a single prompt and exits. The hybrid path runs a server and persists sessions, meaning the stored conversations, so that they survive a container restart. Both paths use the same shared container image.